**I want users to see what my research agent is doing while it answers, in a browser. Does any Claude Managed Agents example do that?**

Look at the Chat SDK quickstart, in `managed-agents/chat-sdk` of the `anthropics/claude-quickstarts` GitHub repository. It is a research analyst in a browser chat, built with Vercel's Chat SDK on top of Claude Managed Agents (beta).

The mapping is one to one: every conversation is a single persistent session, a session being a running agent instance. That session streams its reply into the chat, and meanwhile a live feed displays the tool calls the agent makes. The Chat SDK renders the interface, and the session runs the agent loop server-side, keeps the transcript and sends the events that get displayed.